Developers who need more than 128,000 output tokens in one response, up to 300,000, must submit the request through the Message Batches API, since no other API offers the larger limit. They also need a model listed with a batches ceiling in the output limits table, such as Claude Opus 5.5. The token cap is set in `max_tokens`, spelled `MaxTokens` in Go and C# and `maxTokens` in PHP and Java. The feature that permits the larger value is extended output, which is in beta and is switched on with the `output-300k-2026-03-24` header.